A video-production assistant shows an approval dialog whenever its Claude Managed Agents session goes quiet. That worked until the developer adopted async tools. Now a render call sits waiting for sign-off, and the dialog sometimes never opens.

The trigger is wrong. Ordinarily, a tool call that evaluates to `ask` (the client must allow or deny it) makes the session go idle. With async tools, only that call waits for confirmation, and the `session.status_idle` event might not come. A dialog tied to idleness can miss the request.

Tie the dialog to the tool-use event itself. In the TypeScript SDK, with `showDialog` as the developer's own function:

```ts
for await (const event of stream) {
  if (
    (event.type === 'agent.tool_use' || event.type === 'agent.mcp_tool_use' || event.type === 'agent.custom_tool_use') &&
    event.evaluated_permission === 'ask'
  ) showDialog(event)
}
```

The answer then goes back as a `user.tool_confirmation` event.